# Pull request thread: "Allow both signing algorithms"

The change below was proposed for a web app that uses signing in with Claude, a Beta Service whose behavior can change. The constant lists the algorithms that the app's Python verifier accepts on ID tokens, the signed JWTs that identify the person.

```python
# before
ALLOWED_ALGS = ["ES256"]
# proposed
ALLOWED_ALGS = ["ES256", "RS256"]
```

**Author:** The discovery document advertises ES256 and RS256, so I made the list match it.

**Reviewer:** That list shows what the service supports, and our app uses one of the two. ID tokens are ES256 unless someone switches the app to RS256 in the Claude Console. We should accept only the algorithm that the app is set to. The exception is while a switch is under way. Is one planned?

**Author:** Next month. I assumed that people who signed in before the switch would keep getting ES256 tokens on refresh, so we would need both entries permanently.

**Reviewer:** A refresh follows the app's setting. Once the switch takes effect, a refresh returns an RS256 ID token, even to someone whose sign-in predates it. An ID token also expires 10 minutes after issue, so ES256 tokens issued earlier don't stay valid for long.

**Author:** Isn't it an hour? The response says `expires_in` is `3600`.

**Reviewer:** That field belongs to the access token, which has `token_type` `Bearer` and lasts 1 hour. Sign-in doesn't use the access token. The only field in the token response that identifies the person is `id_token`, and `scope` reports what was granted.

**Outcome:** The list stays at `["ES256"]` for now. It holds both values during the switch and becomes `["RS256"]` afterward.